**Ruby behind a gateway that reads `X-Api-Key`**

To satisfy a gateway that expects the Claude API key in `X-Api-Key`, a Ruby program on the Anthropic SDK release for API version `2026-10-21` swaps the bearer header for `x-api-key`. The swap should happen only on requests that hold the key, so a guard compares `authorization` with `"Bearer #{api_key}"` first. A request redirected to another origin fails that check and continues unchanged. The lambda is installed through the `middleware:` argument of `Anthropic::Client.new`.

```ruby
send_x_api_key = lambda do |req, nxt|
  next nxt.call(req) unless req.headers["authorization"] == "Bearer #{api_key}"
  nxt.call(req.with(headers: {**req.headers.except("authorization"), "x-api-key" => api_key}))
end

client = Anthropic::Client.new(api_key: api_key, middleware: send_x_api_key)
```